**My tally of validation problems looks too low**

*I group `plugin_errors` by `error_code` to see our most common marketplace mistakes. The totals are smaller than what authors say they had to fix. Bug?*

Your tally is counting plugins, not problems. A Claude Enterprise Plugins API validation report has one `{name, error, error_code}` entry for each plugin that a synchronization would skip. If that plugin has several problems, `error_code` holds the code of the first one only. The other problems appear just as text, because `error` joins the messages of all of them.

A plugin with three faults adds one to your count. Show authors the full `error` string so they can fix everything in one pass, and treat the code-based statistics as a count of first problems.